Enable group mappings is the section of User provisioning where Identity Provider (IdP) groups are tied to roles in Claude or Claude Console. Toggle it on, click "Add" next to each role, and pick the corresponding IdP group from the dropdown. With group mappings in use, every user must be assigned to a role-based group to be provisioned an account. Assigning users to groups based on seat tier is optional.